"Move everything," like any move of many projects at once from standalone Claude Design to Claude, skips a design system that has already moved. It keeps skipping that design system even after its artifact in Claude has been deleted. More generally, a later move doesn't update a design system that was moved earlier.